**Making sure only the token script supplies the login**

Ines, a platform engineer at a game studio, wrote a small executable that prints a token for Claude Desktop. She wants that script to be the app's only source of credentials, and so far she has been checking machines by hand for leftover keys.

Claude Desktop on 3P (third-party mode) has a managed-configuration key for this. `inferenceCredentialKind`, labelled "Credential kind" in the app, selects the credential source. It is an enum available since version 1.8555.0, and its values are `static`, `helper-script`, `interactive`, `vendor-profile`, `workforce` and `external-idp`.

She sets `inferenceCredentialKind` to `helper-script` and puts the script's absolute path in `inferenceCredentialHelper`. Once the kind is set, only that source is used. There is no fallback, so the app will not try another credential source if the chosen one fails.